# How to Lay Out the crm-autopilot Lightweight CRM

For owners without a CRM (customer relationship management system), the crm-autopilot skill in Anthropic's Small Business plugin has Claude build a "lightweight CRM" with four tabs. The skill says to resist adding more, since every extra field is one that goes stale and makes the sheet feel like homework.

**Step 1. Create Contacts.** Its columns are Name, Company, Email, Phone, Role, First seen, Last contact and Notes. First seen holds a date, and Last contact is auto-updated on every logged activity.

**Step 2. Create Deals.** Use these ten columns:

- Deal, a short name the owner recognizes
- Company
- Contact
- Value
- Stage
- Next step, which the skill calls "the single most important column"
- Next step date
- Last activity, which is auto-updated
- Source, meaning how they found the business
- Notes

**Step 3. Create Activity.** The columns are Date, Type, Contact, Deal, Summary and Next step set. Date records when the thing happened, not when it was logged. Type is email, call, meeting or note. Summary runs three to five lines, and Next step set is yes or no. Rows are only appended and history is never edited, because the owner relies on this tab when they cannot remember what was agreed.

**Step 4. Create Queue as a filter.** Queue is a filtered view, not a fourth data set. It shows every open deal that has no next step or whose next-step date is in the past. The skill describes it as the tab the owner actually opens.